# Briefing: limits of the employment-legal matter-workspace skill

**Subject.** The matter-workspace skill in the employment-legal plugin of Anthropic's claude-for-legal repository is a thin file-management layer that keeps one client engagement (a matter) separate from the others. It lists four jobs that it does not perform.

**Conflicts.** No conflicts check is run. The skill treats conflicts as the job of the practitioner or firm, and the intake interview for a new matter captures what the user declares.

**Retention.** Retention policy is out of scope, and the skill does not enforce one. Closing a matter archives it and does not delete it. The close subcommand shows this:

```
/employment-legal:matter-workspace close <slug>
```

It directs Claude to confirm that `matters/<slug>/` exists, add a "Closed" entry dated today to the matter's `history.md`, and move the folder to `matters/_archived/<slug>/`, where it stays readable but inactive. If that matter had been active, the `Active matter:` line in the practice-level CLAUDE.md is reset to `none — practice-level context only`.

**Output routing.** Outputs are not auto-routed. The substantive skill chooses where to write; matter-workspace tells it which folder is active, not what to put there.

**Cross-matter judgment.** Whether reading across matters is appropriate is not something the skill decides. The practice-level CLAUDE.md carries a `Cross-matter context` flag, and in the skill's own words, "It reads the flag and obeys."